**Member requirements (MCP Contributor Ladder)**

Member is the role for established contributors to the Model Context Protocol (MCP) under SEP-2148, the Final process proposal created on 2026-01-15. A candidate must show:

- multiple contributions to MCP in code, documentation and/or community work
- at least one merged pull request or accepted contribution
- ongoing engagement with the community, as opposed to one-off contributions
- two-factor authentication enabled on GitHub
- no objections from existing Members within 7 days

The minimum timeline is 2-3 months of active participation. That period is a floor and does not guarantee advancement, which is discretionary. Sponsorship is required as well.